"Connectors: put Claude to work in the tools you use every day" is the title of a live webinar that Anthropic and its partner Andela scheduled for December 18, 2026, from 10:00 to 11:00 AM PT. The session was planned to run 60 minutes, with a live Q&A afterward. Its subject is connecting Claude to the email, calendar, files and chat that people already use. The featured speakers were listed as Cory Hymel, Head of Research at Andela, and Ethan Abrams, Customer Success at Anthropic.